**Since moving from Claude Opus 4.6 to Opus 4.8, my thinking blocks are blank. Is that a bug, and can I just strip the empty ones from the history?**

It isn't a bug, and you shouldn't strip them. The `display` field of the `thinking` parameter controls what a `thinking` block contains, and its default differs by model. Claude 4.6 and earlier models default to `"summarized"`, which returns a summary of the thinking. Claude 4.7 and later models, along with Claude Mythos Preview, default to `"omitted"`, which leaves the block's `thinking` field empty.

To get summaries again on Claude Opus 4.8, send `thinking: {"type": "adaptive", "display": "summarized"}`.

Pass the block back to the Messages API even when its field is empty. Sending the response's `content` array unchanged as the `assistant` message takes care of that.